Message threads work with seven Fable and Mythos models, in addition to a set of Opus, Sonnet and Haiku models. This beta feature of the Claude Messages API stores a conversation on the server briefly so that follow-up requests contain only new messages. The Fable models are `claude-fable-5-2`, `claude-fable-5-1` and `claude-fable-5`. The Mythos models are `claude-mythos-5-2`, `claude-mythos-5-1`, `claude-mythos-5` and `claude-mythos-preview`.